"What is the least my endpoint has to send back?" asks a programmer at a solar installation company. He has a long rulebook planned for staff use of Claude but first wants to see one approval go through.

With Inference hooks, a Claude Enterprise-only feature in which Anthropic asks your HTTPS server for an allow or deny verdict, the starting point is a server that allows everything. It reads the whole body of each `POST`, which can run to megabytes because it holds the transcript. It then replies with HTTP 200, the header `Content-Type: application/json`, and this body:

```json
{"action": "allow"}
```

That stub has a gap he must close later. It accepts any request that arrives, signed or unsigned, so he needs to add signature verification before he enforces verdicts.